"Require SSO for Claude" is the Claude Enterprise setting that an Owner turns off to undo premature enforcement of single sign-on (SSO). An admin should enforce SSO only after groups, mappings and role-based access control (RBAC) roles are fully configured and tested. Enforcing it early locks out everyone who has not been provisioned yet, and those users cannot regain access by themselves. An Owner who is still able to sign in can usually turn the setting off. Otherwise, the organization contacts Support.